**Q: We have several tiny source files. I assume the Claude Code Migration Kit lets an agent merge them into one target file when that looks cleaner?**

Not on the agent's own judgment. The kit's `RULEBOOK.md` template has you define a mapping from source paths to target paths, and the entry reads:

```
Source `[path pattern]` → target `[path pattern]`. One source file, one target file, no exceptions without a rule here.
```

Merging files is an exception to that one-to-one mapping, so it is allowed only if a rule written in the rulebook permits it. The same list in section 4 of the template also leaves two placeholders for you to fill in: a module/package naming rule and a test file naming rule.